**Q: I edited one sentence near the top of my prompt. Does the Claude API still reuse the cache for the unchanged text below it?**

No. Prompt caching in the Claude API is a prefix match. The prefix is the rendered prompt read from its very beginning up to a cache breakpoint, which is a content block marked with `cache_control`. A change anywhere in that prefix invalidates the cache for everything that comes after the change. The paragraphs below your edited sentence may be identical to those in the previous request, but they now follow different content, so their cached version can't be reused. The cache doesn't match unchanged chunks independently of what precedes them. If some part of your prompt needs to vary, place it after the content you want cached.